Partway through a Claude API conversation, an application sometimes has to switch modes, supply updated context or inject dynamic state. Such an instruction comes from the operator, who runs the application, and it arrives after turns have already been exchanged. On models and platforms that support the feature (Claude Opus 5 is one such model), the way to deliver it is to append `{"role": "system", "content": "..."}` to `messages[]`. An entry of that shape is known as a mid-conversation system message.